Sun-hee triages security reports for a payments library and has seen auditors talk themselves into false claims. She asks what stops an AI audit from doing the same.

In step 7 of the early reachability audit, stage 2 of the attack-surface-analysis skill in the Claude Security plugin for Claude Code, every finding is validated adversarially. Unintended-early items, state-ordering gaps, and boundary bookkeeping defects all go to a clean agent, which receives the claim and its coordinates but never the auditor's trace or notes.

Only confirmed findings enter the report and the counts. Refuted and unresolved items are recorded separately, so Sun-hee can still see them. Inventory items that are not findings keep their recorded traces and skip this review, because the clean agent's time goes to the findings.